**Q: Just checking my cleanup for raw screen share in the Zoom Video SDK: unsubscribe from the pipe first, then delete my delegate myself. Correct order?**

Yes, that matches the Zoom plugin's Windows example in the `anthropics/knowledge-work-plugins` repository, with one more step at the end. The example gets the raw data pipe from `pShareAction->getSharePipe()` and, if the pipe is not null, calls `unSubscribe` with the delegate. It then deletes the delegate and erases its entry from the tracking map:

```cpp
IZoomVideoSDKRawDataPipe* sharePipe = pShareAction->getSharePipe();
if (sharePipe) {
    sharePipe->unSubscribe(it->second);
}

delete it->second;
shareDataDelegates_.erase(it);
```

`shareDataDelegates_` maps each share action to its delegate, `it` is the entry found for `pShareAction`, and `it->second` is the delegate. The delete and erase happen even when the pipe is null.